# Checklist for a prospective MCP Lead or Facilitator

Every working group and interest group in the Model Context Protocol (MCP) project has one or more Leads. In an interest group the role is named Facilitator. Use this list before putting yourself forward.

**Qualifications**

- You hold at least Member status in the project.
- You have shown sustained engagement with the group's scope.
- You can facilitate across organizations and represent several perspectives fairly.
- You can commit to running the group's operations. For the Lead of a working group, that comes to 2 to 3 hours a week.

**Sponsorship**

- At least two Core Maintainers, or one Lead Maintainer, sponsor the group and its leadership.

**What you do not need**

- Maintainer status is not required. Leading a group counts toward advancement to Maintainer. Until you are one, you work with a Maintainer for merge decisions.

**Duties that every Lead and Facilitator accepts**

- Schedule regular meetings and run them.
- Set agendas together with participants, and publish them ahead of time.
- See that meeting notes get published.
- Keep the charter and the rest of the group's documentation up to date.
- Maintain the member list and access list in the access repository (https://github.com/modelcontextprotocol/access).
- Recruit and retain a broad membership that spans organizations and perspectives.